**Can I get a workspace's compartment ID programmatically, or only by clicking around the Claude Console?**

Both routes work. The Get Workspace endpoint returns the value in the `compartment_id` field, so a script can read it from there.

In the Claude Console, open the Data retention page at `https://platform.claude.com/data-controls/retention`, choose the workspace in the dropdown menu at the top, and copy **Compartment ID** from under **Encryption key**.

You need this value when setting up customer-managed encryption keys (CMEK) on Claude Platform on AWS, because the sample AWS KMS key policy has a `<COMPARTMENT_UUID>` placeholder that the compartment ID fills. Check that you selected or requested the workspace you intend to attach the key to. The compartment ID is a different value from the workspace ID, which starts with `wrkspc_`.